When your build bundles the TypeScript Agent SDK along with the rest of your application's dependencies, the package root is not the entry to import. Check two versions first: the SDK must be v0.3.282 or later, and TypeScript must be 5.0 or later for the entry's types. With those met, change the import path from `@anthropic-ai/claude-agent-sdk` to `@anthropic-ai/claude-agent-sdk/core`.